Keeping a leftover API key off a customer's requests depends on how the Anthropic SDK gets that customer's OAuth access token. Take a single-tenant deployment using Linked billing, from the Claude Platform OAuth beta, where `ANTHROPIC_API_KEY` is still set. If the SDK client picks the token up from `ANTHROPIC_AUTH_TOKEN`, the key is what gets sent, and the token is left out. If the code hands over the token while constructing the client, the token is the only credential on the request. The protective choice is therefore passing it as the client's authentication token at build time.